A product manager for a gardening-advice app tells her team that no upgrade work needs planning, since `claude-sonnet-4-6` has no date in it and will surely roll forward to whichever Sonnet is best.

This is a common misreading. For the Claude 4.6 generation and later, a dateless model ID is the canonical ID of that release and maps to one fixed snapshot of the model. It does not route requests to the latest or best-performing version.

The confusion comes from appearance. `claude-sonnet-4-6` resembles `claude-haiku-4-5`, a Claude API alias that points to the most recent dated snapshot for its minor version. The Claude Sonnet 4.6 name is no such pointer, because it is the snapshot itself.

To move the app to Claude Sonnet 5, someone has to change the requests to send `claude-sonnet-5`.